Actual results and projections on a pitch deck's financial summary slide must be easy to tell apart, so historical periods carry the suffix A (actual) and projected periods carry E (estimate). A header row following this convention looks like this:

```
Metric | FY[Year-2] | FY[Year-1] | FY[Year]A | FY[Year+1]E | FY[Year+2]E
```

That row is the example given in `slide-templates.md`, the content mapping reference of the Pitch Agent plugin's pitch-deck skill in the anthropics/financial-services GitHub repository.